# Briefing: Data Protection Review in the Legal Plugin's /review-contract Skill

**Context.** Anthropic's knowledge-work-plugins GitHub repository includes a legal plugin for in-house legal teams. Its `/review-contract` skill carries detailed guidance for six clause areas: limitation of liability, indemnification, intellectual property, data protection, term and termination, and governing law and dispute resolution. Each area has a list of key elements to review and a list of common issues. This briefing covers data protection.

**What Claude is told to check.** The first question is whether the deal requires a Data Processing Agreement or Addendum (DPA). The skill then points to the classification of data controller versus data processor, sub-processor rights and notification obligations, duties to delete or return data on termination, security requirements and audit rights, and purpose limitation for the processing.

**Reference points.** For the data breach notification timeline, the skill gives 72 hours for GDPR. For cross-border data transfers, it names three mechanisms: SCCs, adequacy decisions and binding corporate rules.

**Common problems.** The skill lists five:

1. Personal data is being processed and there is no DPA.
2. Sub-processors have blanket authorization with no notification.
3. The breach notification timeline is longer than regulatory requirements.
4. Data moves internationally with no cross-border transfer protections.
5. The data deletion provisions are inadequate.

**Limits.** The plugin does not provide legal advice, and licensed attorneys should review its analysis before anyone relies on it. Its default playbook examples reflect U.S. positions and jurisdictions (Delaware, New York, California), so organizations under other legal systems, such as the EU, UK, Netherlands or Australia, must customize the playbook in `.claude/legal.local.md` before relying on the analysis.